To create a channel with the Zoom Video Management API, an integration sends POST, and to list channels it sends GET. The HTTP method is the only difference, because both requests go to one path under the base URL `https://api.zoom.us/v2`. As inventoried by the partner-built Zoom plugin for Claude, the create operation is `createChannel`, the list operation is `listVideoChannels`, and the shared path is:

```
/video_management/channels
```